**Q: New to this. What pieces do I need to run Claude's computer use?**

Computer use is the feature that lets Claude control a desktop environment, and a typical setup has three components:

- A Docker container running a desktop environment
- A browser instance that Claude can control
- A chat interface where you give Claude instructions

All of this is completely isolated from your main system. You describe the task in the chat interface, and Claude carries it out in the isolated desktop and browser by taking screenshots, clicking and typing. Keep the isolation in place whenever you run computer use, because it is what lets Claude interact with applications and websites without putting your personal data or system security at risk.